**Telling whose tokens a usage row counts**

To match a row of per-user token counts to a person, read the nested object that holds an ID like `user_01AbCdEfGhIjKlMnOpQrSt`. In Anthropic's sample response that ID sits in `user_id`, next to `name`, `email_address`, a true-or-false `deleted` field, and `type` set to `"user_actor"`. The object is called `actor`, and every row in `data` has one when a Claude Enterprise organization calls the Claude API's legacy Get Per-User Token Usage endpoint, `/v1/organizations/analytics/user_usage_report`, with a `read:analytics` key.